The AI Fluency Framework operates on two levels. As a descriptive model, it describes what happens when people work with AI. As a normative guide, it steers them toward better practices. Claude Academy's course on teaching AI Fluency treats this dual nature as crucial for educators to understand, because students need to grasp both how AI interactions work and how to improve them.